**TravExp plugin for Claude: two tools, correct? Which ones?**

Correct, there are two. TravExp, a Claude marketplace plugin for creating interactive travel itineraries, lists these tools:

```
generate_itinerary
text_to_itinerary
```

The names are written in lowercase with underscores, exactly as shown. For context on what the plugin does overall, the TravExp listing describes two ways to use it: a user can start a fresh trip plan, or transform an itinerary that Claude has already generated into a TravExp experience. The listing's Tools section contains only `generate_itinerary` and `text_to_itinerary`.